**Q: Way to get a status check from Claude Tag mid-task?**

Reply in the same Slack thread where the session is running. Something as short as "how's it going?" is enough. Claude Tag reads new replies in the thread while it works, so your check-in reaches the session that is handling the task. Keep the question in that thread, because a thread with a working session is bound to its own session. If Jordan asked Claude to pull together open launch items and wants an update a few minutes in, Jordan types the question under the original request.